**I just wrote my first Skill and Claude never seems to use it. How should I word the description?**

Describe capabilities and scenarios instead of listing generic keywords. A Skill's description is the SKILL.md field that tells Claude when to activate it, and Anthropic's November 19, 2025 article "How to create Skills: Key steps, limitations, and examples" advises including action verbs, specific file types and clear use cases. Its example replaces the vague "document processing skill" with "extract tables from PDFs and convert to CSV format for data analysis workflows." The second version has verbs (extract, convert), file types (PDF, CSV) and a use case (data analysis workflows).